An operations lead at a shipping-news briefing service wants every safety stop smoothed over. The developer already sends Claude Opus 5.6 Anthropic's sample refusal note, a `user` message saying that a safety classifier stopped the response, that the model should "Assume the stop was right," and that it shouldn't produce the content again. Now some five-topic briefings come back with harmless topics missing, and one thread keeps returning `stop_reason: "refusal"`.

Both symptoms match the note's known tradeoffs. In Anthropic's testing, it reduced how often Claude Opus 5.6 argued with a refusal, and it also made the model more likely to leave other parts of the stopped request unfinished. The service should check which topics were covered.

The note doesn't prevent repeat refusals either. A conversation that keeps the refused request can be refused again until its context is reset, so the stuck thread needs a context reset.